Yusuf fixed a billing bug last week in a Code session and discussed the same bug in a separate chat. Now he opens a Chat conversation in Claude Desktop on third-party (3P) and asks Claude to look up everything from both.

Claude can reach only part of that history. In Claude Desktop 19.56994.0 or later, Claude in Chat can search and read the user's earlier chats and tasks on the device, without asking first, though this access can be turned off. It cannot read Code sessions. Before 19.56994.0, it can't read other chats and tasks either.

On 19.56994.0 or later, with the access left on, Claude can find Yusuf's earlier chat about the bug. For details that exist only in the Code session, he supplies them himself, for example as an attached file.